**Q: We're an engineering org trying to decide where to focus. Did Anthropic say what to prioritize for agentic coding in 2026?**

Anthropic named four areas that it said demanded immediate attention from organizations planning their 2026 priorities. The list appeared in its January 21, 2026 article, "Eight trends defining how software gets built in 2026," which covered agentic coding, or building software with AI coding agents. The four areas were:

1. Mastering multi-agent coordination.
2. Scaling human-agent oversight through AI-automated review.
3. Extending agentic coding beyond engineering teams.
4. Embedding security architecture from the earliest stages.

That article also introduced Anthropic's 2026 Agentic Coding Trends Report, which set out eight trends the company predicted for the year.